Keeping pages limited to urgent escalations starts with saying so: tell Claude that a person gets mentioned for a P1 and for nothing else. Claude also has to know which severity levels the team uses, who the owners are and whom to contact for a P1. Where past messages in the escalations channel don't already make these clear, write them out. All of this belongs in the one-time triage instruction that a support team sends to Claude Tag.